# Worked example: asking Claude a question from a C# console app

A .NET developer wants to send one question to `claude-opus-5-6` and see the reply in a terminal. The Anthropic C# SDK ships as a package called simply `Anthropic`, so setup takes three commands:

```bash
dotnet new console -n ClaudeQuickstart
cd ClaudeQuickstart
dotnet add package Anthropic
```

Next, the developer replaces everything in `Program.cs`:

```csharp
using Anthropic;
using Anthropic.Models.Messages;

var client = new AnthropicClient();

var message = await client.Messages.Create(new MessageCreateParams
{
    Model = Model.ClaudeOpus5_6,
    MaxTokens = 1000,
    Messages =
    [
        new UserMessageParam
        {
            Content = "How does a heat pump work?",
        },
    ],
});

foreach (var block in message.Content)
{
    if (block.TryPickText(out var textBlock))
    {
        Console.WriteLine(textBlock.Text);
    }
}
```

Two `using` lines open the file: `Anthropic` and `Anthropic.Models.Messages`. The request to the Claude Messages API is a `MessageCreateParams` object passed to `client.Messages.Create`, and the call is awaited. Within that object, the constant `Model.ClaudeOpus5_6` selects the model, `MaxTokens` is 1000, and the lone message is a `UserMessageParam` whose `Content` is the question.

The reply arrives in `message.Content` as a series of content blocks. For each one, `TryPickText` reports whether the block is text and, when it is, hands it back through the `out` variable so that `textBlock.Text` can be written to the console. Other blocks are skipped.

With credentials in place (`ANTHROPIC_API_KEY` or an `ant auth login` sign-in), the developer types `dotnet run` and reads Claude's explanation.